**Bringing existing sites into Claude's browser**

A Windows user can carry existing sites over from Firefox alone, while someone on macOS or Linux (beta) can pick Firefox, Chromium, Brave, Edge, or Chrome. Safari isn't supported. The feature that does this is cookie import in the built-in browser of Claude Desktop. It disappears for Team and Enterprise members whose owner has disabled it, and logging in to each site directly remains possible for them.